An online bookshop at `example.com` has bought a second storefront at `example.org` and wants Claude account logins to return there too. Its OAuth app is live, and none of its registered return addresses are on the new domain.

Under Sign in with Claude (beta), this addition starts a review. A redirect URI is the address that the browser returns to after sign-in. When a new one isn't local and isn't under the same proven domain as the homepage or a registered redirect URI, the live app goes back to review. Both the new URI and the homepage must be on a proven domain, one verified through DNS.

During the review, people can usually still sign in, but they see the homepage's hostname in place of the app's name and logo. If Anthropic declines the change or hasn't approved it after 14 days, only test users can sign in.